**Change notifications in the Model Context Protocol (2026-07-28)**

A Model Context Protocol (MCP) server exposes prompts and resources to a client, and both can change while the client is using them. The 2026-07-28 specification lets the server report such changes through JSON-RPC notifications, which are messages that expect no response. The client has to ask for these notifications with a `subscriptions/listen` request, and each kind has its own opt-in field.

- `notifications/prompts/list_changed` (`PromptListChangedNotification`) tells the client that the set of prompts on offer is different now. It is optional, and it travels on the `subscriptions/listen` stream only if the client asked with the `promptsListChanged` filter field.
- `notifications/resources/list_changed` (`ResourceListChangedNotification`) reports that the list of resources the client can read from has changed. It is also optional, and it depends on the `resourcesListChanged` filter field.
- `notifications/resources/updated` (`ResourceUpdatedNotification`) says that a resource changed and may need another read. The server sends it only for resources the client opted in to through `resourceSubscriptions`.

The server confirms a new subscription with `notifications/subscriptions/acknowledged` (`SubscriptionsAcknowledgedNotification`). That message establishes two things for the client: the subscription exists, and these are the notification types the server agreed to honor.

A notification identifies its subscription through metadata. The ID sits in `params._meta`, under the key `io.modelcontextprotocol/subscriptionId`:

```json
{
  "jsonrpc": "2.0",
  "method": "notifications/prompts/list_changed",
  "params": {
    "_meta": {
      "io.modelcontextprotocol/subscriptionId": "listen-1"
    }
  }
}
```

Here the prompt list changed, and the message belongs to the subscription `listen-1`.